**Troubleshooting: a Claude Tag method is missing in the Anthropic TypeScript SDK**

*Symptom: `claudeTag` is not found on the client.* Claude Tag administration is a beta feature of the SDK and sits at `client.beta.organization.claudeTag`, where `slackChannels`, `slackWorkspaces` and `bundles` are found. Their HTTP paths start with `/v1/organizations/claude_tag/`.

*Symptom: `slackWorkspaces.create` or `slackWorkspaces.delete` does not exist.* Neither method is part of the resource. A Slack workspace can be fetched with `retrieve(id, ...)` or changed with `update(id, ...)`, GET and POST on /v1/organizations/claude_tag/slack_workspaces/{id}, each returning `BetaClaudeTagSlackWorkspace`. The third and last method, `list({ ...params })`, returns `BetaClaudeTagSlackWorkspacesPageCursor` from GET /v1/organizations/claude_tag/slack_workspaces.

The neighbouring `slackChannels` resource does have both. Its `create({ ...params })` posts to /v1/organizations/claude_tag/slack_channels and returns `BetaClaudeTagSlackChannel`, as do `retrieve(id, ...)` and `update(id, ...)`. Its `delete(id, ...)` sends DELETE to /v1/organizations/claude_tag/slack_channels/{id} and returns `BetaClaudeTagDeletedSlackChannel`, while `list({ ...params })` returns `BetaClaudeTagSlackChannelsPageCursor`.

*Symptom: `bundles.plugins.list` or `bundles.plugins.create` does not exist.* A bundle's plugins have two methods, both keyed by the bundle's ID. Read them with `retrieve(bundleID, { ...params })` and change them with `update(bundleID, { ...params })`. These are GET and POST on /v1/organizations/claude_tag/bundles/{bundle_id}/plugins, and both return `BetaClaudeTagBundlePlugins`.

*Symptom: `bundles.repositories.delete` does not exist.* Repositories have the same two-method shape. `retrieve(bundleID, { ...params })` and `update(bundleID, { ...params })` act on /v1/organizations/claude_tag/bundles/{bundle_id}/repositories with GET and POST, and each returns `BetaClaudeTagBundleRepositories`.